Calling a Zoom QoS summary endpoint requires a base URL, and checking its official definition requires the OpenAPI document. According to the Zoom plugin for Claude in anthropics/knowledge-work-plugins, requests go to `https://api.zoom.us/v2`, while the canonical OpenAPI JSON is published at https://developers.zoom.us/api-hub/qss/methods/endpoints.json. Both addresses belong to the Zoom QSS API and appear under "Canonical Source" in the plugin's `skills/rest-api/references/qss.md`.